Before agreeing to help a teammate customize their coding assistant, a front-end engineer who writes TypeScript every day wants to know what the extension code actually is and at what moments it runs.

In Claude Code, these extensions are called mods. Anthropic describes them as small TypeScript functions that hook into what Claude Code does. The examples it gives of such actions are calling a tool, asking for permission, and drawing part of the screen. For any hooked action, a mod has three possible positions: it can run before the action, after it, or instead of it. So a function attached to a tool call can act ahead of the call, follow it, or take its place. The engineer's existing TypeScript knowledge matches the language mods are written in. One caution applies: mods aren't sandboxed, so they should come only from trusted sources.